**Q: What decides the overall shape of an ELA lesson in `k12-lesson-plan-creation`?**

Grade band does. The ELA (English language arts) reference of the `k12-lesson-plan-creation` skill, which is included with Claude for Teachers, calls grade band "the primary structural branch." Claude is told to determine the band from the grade level and apply the matching structure before drafting. There are four bands:

- K–2 is foundational literacy, meaning phonics/decoding or read-aloud/comprehension.
- Grades 3–5 are transitional comprehension.
- Grades 6–8 are literary and rhetorical analysis.
- Grades 9–12 are sophisticated analysis and argument.

A request for a grade 4 lesson therefore gets the transitional comprehension structure, and a grade 7 request gets the literary and rhetorical analysis structure.